**Q: I keep seeing a "Governance WG" mentioned around the Model Context Protocol project. What does it actually do?**

The MCP Governance Working Group looks after how the Model Context Protocol (MCP) project governs itself. Its charter lists its group type as Working Group, and its mission is to refine, document, and steward the project's governance processes and community values. It also gives the project a single home for revising its governance documentation as MCP grows, so changes to those documents have one group to go to. The group does not write the protocol. It never owns specification sections, and protocol changes go through the SEP process, MCP's route for proposing changes, and the relevant spec-producing Working Group.